Dmitri builds data dashboards on a remote Linux box, connected through an SSH session in the Claude Code desktop app. After a company policy rollout, his HTML report still appears in the Browser pane, but the script-driven charts stay blank, and clicking the file in the **Files** pane shows markup instead.

Both symptoms fit the managed setting `disableBrowserExternalNavigation` being `true`. Its main job is to turn off external browsing in the Browser pane for people and Claude, and it also changes how SSH and WSL sessions treat HTML:

- The Browser pane still opens HTML previews, but those previews don't run scripts.
- The **Files** pane opens HTML files as code. This part requires Claude Desktop v7.37095.0 or later.

A colleague working in a WSL session under the same policy would see the same two effects. The key is set in managed settings and is read by the desktop app only.